A controller at a small crypto fund asks Claude to pull her wallets' on-chain data into Tres Finance. She wants to know exactly what will run before anything starts. The `tres-data-collection-commit` skill in the TRES Finance plugin for Claude Code builds in that checkpoint. Before triggering a commit, the job that collects on-chain data for onboarded wallets, the skill tells Claude to show a short plain-text summary of the org, the collection mode and the wallets, then ask for explicit confirmation:

```
About to trigger a Commit in Tres Finance:

  Org:       Acme Labs
  Mode:      Full data collection (transactions + balances)
  Wallets:   All wallets in the org

Shall I run it now?
```

Only an affirmative reply such as `yes`, `confirm` or `go ahead` starts the run. If she answers "hold on, the mode looks wrong", Claude treats that as "not yet" and asks what to change.